Every Friday, an engineer at a furniture retailer runs a homegrown script that feeds product specs to a Claude-based description writer and scores each result with a function the merchandising team tuned. She wants a browsable report of the results but fears losing both pieces to someone else's template.

In the `/claude-api build-eval` workflow, neither is discarded. An existing grader, the code that scores an output, is wrapped and its logic is left intact. An existing harness, the script that runs the app over the inputs, is not replaced by the workflow's scaffold. It gets a thin adapter that writes `results.jsonl` and a `traces/` directory in the shape that the report's schema defines. That output shape is the only contract the report needs, so the Friday script keeps running her app as before while the adapter translates its results.